**The "object is gone" warning in an Anthropic Terraform provider plan**

This warning appears in the first plan after someone deletes or archives a Terraform-managed object outside Terraform, and the same plan proposes to create the object again. One combination behaves differently. When the object is a service account, a workspace service account, or a federation resource, and the provider's credential is a federation profile or login without the `org:admin` scope, the plan returns an error in place of the warning and the proposal.